**Claude's metrics narrative is decent, but it doesn't sound like ours, and I can't tell which claims need double-checking. Tips?**

Two small changes in Claude Cowork address those problems. For style, drop an example narrative you like into the working folder, the folder on your machine that Claude reads from and writes to. Claude then matches its structure and voice. For review, add this to your prompt:

```
flag anything you're not confident about
```

Claude marks the uncertain parts, so you know where to look first when you go through the draft. The two practices are independent, and you can use both in the same run.